**Where do the KMS details go when I update an external key, and which clouds are covered?**

*I need to change the KMS settings on a config. What's the field, and is it AWS only?*

Use `provider_config`, the body parameter of the Claude API's Update External Key endpoint (`POST /v1/organizations/external_keys/{external_key_id}`) that holds the KMS provider identity and auth coordinates. It isn't limited to AWS: the value can be a `BetaAWSExternalKeyConfig`, a `BetaGCPExternalKeyConfig` or a `BetaAzureExternalKeyConfigParam`, or null. Make the change before a workspace attaches, because `provider_config` cannot be changed once any workspace references the config. For a Google Cloud key, the provider and `key_name` are fixed regardless of attachment.